A developer building a podcast show-notes generator in Java needs one extra field inside the metadata object of a Claude request. She has been looking at the top-level request builder, but the field belongs one level down, and the metadata builder has no named method for it.

For undocumented parameters on nested headers, query parameters or body classes, the Anthropic Java SDK puts the method on the nested builder. It is called `putAdditionalProperty()`, and here it takes a name and a `JsonValue`, the SDK's type for raw JSON:

```java
Metadata metadata = Metadata.builder()
    .putAdditionalProperty("secretProperty", JsonValue.from("42"))
    .build();

MessageCreateParams params = MessageCreateParams.builder()
    .maxTokens(1024L)
    .addUserMessage("Write show notes")
    .model(Model.CLAUDE_OPUS_5_6)
    .metadata(metadata)
    .build();
```

To read the value later, she calls `_additionalProperties()` on the nested built object, `metadata`. As with every `putAdditional` method, the input should be trusted data.